**Explaining one stubborn difference**

A junior analyst has a report with one row where two sets of records disagree. Her manager's question is short: where did this come from? Knowing that the row is off does not answer it.

The `break-trace` skill in the GL Reconciler plugin for Claude addresses that question. A break is a mismatch found when reconciling records such as a general ledger and a subledger. According to the plugin's marketplace listing, `break-trace` root-causes a reconciliation break to its source transaction or posting.

The method starts at the break row, which the analyst already has. From there the skill follows the audit trail back to the originating entry on each side of the reconciliation. It then states what differs and why. Those two statements, tied to the original entries on both sides, are what the analyst can bring to her manager.